**Create Agent on Amazon Bedrock: the 200 response**

Create Agent (`POST /anthropic/v1/agents`) for Claude Managed Agents on Amazon Bedrock (beta) returns status 200 and an object with `"type": "agent"` when it succeeds. The object's `id` looks like `agent_011CZkYpogX7uDKUyvBTophP`, and `version` is 1 for a new agent. The remaining fields are `archived_at`, `created_at`, `created_by`, `description`, `mcp_servers`, `metadata`, `model`, `multiagent`, `name`, `resource_arn`, `skills`, `system`, `tools`, `updated_at` and `execution_identity`.